# How to list your organization's federation rules with curl

The Claude API's beta organization endpoints include List Federation Rules, which returns the federation rules in your organization. These are workload identity federation (WIF) rules. The route is `GET /v1/organizations/federation_rules`.

**Step 1: Get the right credential.** The endpoint requires an OAuth access token that carries the `org:admin` scope. You can obtain one in either of two ways: run `ant auth login --scope org:admin`, or get the token from a workload identity federation rule. An Admin API key does not work here, because the endpoint does not accept Admin API keys.

**Step 2: Send the request.** Pass the token as a bearer value in the `Authorization` header:

```bash
curl https://api.anthropic.com/v1/organizations/federation_rules \
    -H 'anthropic-version: 2026-10-21' \
    -H "Authorization: Bearer $ANTHROPIC_API_KEY"
```

The variable name `ANTHROPIC_API_KEY` can mislead. For this call, the value stored in it must be the `org:admin` OAuth access token from step 1.

**Step 3: Know which headers are optional.** The endpoint takes two optional headers. One is `anthropic-version`, a string, which the command above sets to `2026-10-21`. The other is `anthropic-beta`, an array of `AnthropicBeta` values, which the command above omits.

**Step 4: Read the response.** A successful call returns status 200 and an object with two top-level fields. The `data` field is an array of `BetaFederationRule` objects, one for each rule on the current page. The `next_page` field is either a string or null. A string means that more results remain, and null means that you have reached the end of the list.